Who may approve a build is set by comma-separated GitHub usernames in `AUTHORIZED_APPROVERS`. Preview hosting is described by three CDK deploy outputs: the S3 bucket in `PREVIEWS_BUCKET_NAME`, the CloudFront domain in `PREVIEWS_CDN_DOMAIN`, and the distribution ID for cache invalidation in `PREVIEWS_DISTRIBUTION_ID`. The region goes in `AWS_REGION`, the AgentCore runtime ID printed by `make create-runtime` in `AGENTCORE_AGENT_ID`, and the generated app's CDK stack name in `APP_CDK_STACK_NAME`. These are the GitHub Actions variables of the archived Long-Horizon Coding Agent Demo.